Two size limits apply to very long chats exported from Claude Cowork's retired Dispatch feature: 64 MiB for a download and 20 MiB for a copy. In either case the newest messages are the ones kept. The smaller limit belongs to "Copy to project," available on Pro, Max, and Ultra plans, which places the chat history in the project's Library as a file Claude can read so that work can resume. The larger limit belongs to "Download files."